Exact time zones and verified access details are the two features that Automations.app specifies for the Discord event copy drafted by one of its skills. That copy can promote an event, remind people of it, lay out its agenda, announce its cancellation or deal with attendance. The skill is `discord-community-event-promotions`, part of the Claude marketplace plugin Discord Messages Skills by Automations.app.